A concert-tour planner's log shows a puzzling sequence near the spending limit. The agent waits for a venue lookup result, the app sends it, the status flips to `running`, and the app announces "Planning resumed." No new planning follows.

This order of events is possible in a Claude Managed Agents session (beta, header `managed-agents-2026-04-01`) that has async tools and a budget, the hard spend ceiling set at creation. An idle event with `requires_action` can come before `budget_reached`. After the app sends its confirmation or tool result, the session can go `running` again without making any model request, and then go idle with `budget_reached`.

The app should not read that `running` status as proof that the model is working again. It should wait for the next `session.status_idle` event and check `stop_reason`. If the value is `budget_reached`, changing or removing the budget resumes the paused work.